While auditing permissions for a language-subtitling tool on Claude Platform on AWS, an administrator wants to know which Claude Console screens his AWS IAM policies actually control.

IAM actions govern only pages that read and write data through the AWS gateway. The rest reach Anthropic directly and bypass IAM action checks.

**Through the gateway:** Files, Skills, Batches, Sessions, Environments, Credential vaults, Memory stores, Webhooks, Encryption keys, Workspaces (except spend limits), and Agents (except the **Observability** tab).

**Direct to Anthropic:** Usage, Cost, Logs, HIPAA compliance, Spend limits, Rate limits (except the **Request higher limits** button), Agents overview (except the list of agents), and Compliance (except the **Compliance API** toggle).

So a policy can restrict the Batches page, but denying IAM actions leaves the Cost page untouched. Some direct pages depend on the Console role: Logs, HIPAA compliance, and Compliance require Admin.